**Edge cases for a mixed-tool handler**

*My Claude API handler collects client `tool_use` blocks and, on `stop_reason: "tool_use"`, sends back `tool_result` blocks with the same tools. I built it for turns mixing web fetch with my tool. What happens when they aren't mixed?*

It remains correct. A turn with only client calls, meaning tools your code runs, follows the identical continuation path. A turn with only server calls, meaning tools the API runs, needs no `tool_result` blocks from you, since its result blocks are normally in the response already.

One case needs its own branch. A server-only turn can come back suspended, for example with `pause_turn`. Re-send that response as-is with the same tools. If the request enables Resumable Messages (beta), continue with its resumption token.